The official MCP PHP SDK (`mcp/sdk`) underlies the client-side MCP helpers in Anthropic's PHP SDK, and the official `mcp` gem plays that role in Ruby. The helpers convert between Model Context Protocol (MCP) types and Claude API types for a connection that you manage.

For PHP, Composer installs three packages:

```bash
composer require "anthropic-ai/sdk" "guzzlehttp/guzzle:^7" "mcp/sdk"
```

For Ruby, Bundler adds two gems:

```bash
bundle add anthropic mcp
```